A platform engineer at a logistics firm, Tomasz, wants to read what a scheduled error-report agent is made of before he creates anything. In the Sentry triage quickstart for Claude Managed Agents (`managed-agents/sentry` in anthropics/claude-quickstarts), the agent, environment and vault are plain files for `ant apply`: `agents/sentry-triage.md`, `environments/sentry-triage.yaml` and `vaults/sentry-triage.yaml`. The agent file's frontmatter is the configuration and its prose is the system prompt.

One script turns them into resources:

```bash
./agents/setup.sh --org <org-slug> --project <project-slug>
```

`agents/setup.sh` records the organization and project slugs, runs `ant apply`, and creates the OAuth credential if the vault has none. On re-runs it also syncs the deployment, so when Tomasz edits the prompt and runs the script again, the edit is published as a new agent version and the deployment is re-pinned to it.